A test-suite generator in Rust worked well for small modules. To cover a big one, its developer allowed Claude 25,000 tokens of output, and now the call errors out without the request ever leaving the machine.

The cause is a threshold in the Claude API Rust SDK. When `max_tokens`, the cap on output length, is above 21,333 and the default timeout is in use, the non-streaming `create()` fails before sending. Requests above that number should be streamed with `create_stream()`:

```rust
let params = params.max_tokens(25000);
let mut stream = client.messages().create_stream(params).accumulate().await?;
let message = stream.final_message().await?;
```

The generator doesn't have to display anything live. Because `accumulate()` is called before `.await`, the stream builds the final message, and `final_message()` returns it complete without an event loop.